**Callers hang up when the voice bot goes quiet**

*We run a phone assistant on Claude. Whenever it looks up an order, the line goes silent and people think the call dropped. There's no screen for a thinking summary, so what else is there?*

Cover the gap from the application's side. In a voice product, play a short spoken holding phrase when a tool call starts, such as "Let me check that order." The on-screen counterpart is a status line naming the current tool. Both fill the same silence that the Claude API's thinking `display` field addresses, but your own code produces them. They change how long the wait feels more than how long it is. Measure when the caller first hears anything, track when the answer starts and finishes, and run your eval.